Standalone Claude Design, the site at claude.ai/design, closes on December 14, 2026, because Claude Design now lives inside Claude. The standalone site remains accessible and usable up to that date. Anyone with projects there should either move them to Claude, where each one becomes an artifact, or download them before the closing date arrives.